The business-pulse skill, part of Anthropic's small-business plugin, tells Claude not to ask permission before pulling data. Its reasoning is that an owner who invoked the pulse, the skill's business briefing, has already implicitly approved the data pull. Questions like "should I check QuickBooks?" or "can I read your emails?" defeat the purpose of a skill whose core value is doing the work without prompting. They also add round trips before anything useful is delivered and erode trust in the skill as an autonomous assistant.